# Worked example: a TypeScript contract reviewer with dynamic workflows in Claude Managed Agents

A team wants an agent in Claude Managed Agents (beta) that reviews a contract or two directly and fans out over larger sets. Dynamic workflows fit: the agent writes a program that runs many agents in phases, and the server executes it as a workflow run. The TypeScript call takes the same fields as Python's `client.beta.agents.create`.

```typescript
const agent = await client.beta.agents.create({
  name: "Contract Reviewer",
  model: "claude-opus-5-6",
  system: "You review contracts. When you're asked to review more than a few contracts, start a workflow run that reads them in parallel and combines the findings. Review one or two contracts yourself, without a run.",
  tools: [{
    type: "agent_toolset_20260401",
    default_config: { permission_policy: { type: "auto" } },
    configs: [{ name: "web_fetch", enabled: false }, { name: "web_search", enabled: false }],
  }],
  multiagent: { type: "multiagent_20261001", workflows: { type: "enabled" } },
});
```

The last field is the switch. Although `multiagent_20261001` enables workflows unless told otherwise, stating `workflows: { type: "enabled" }` explicitly is recommended.

Later the team wants runs to reuse reviewer agents it has already created. It lists them in `workflows.predefined_agents`, which takes up to 20 entries in the forms that `subagents.predefined_agents` accepts. To limit runs to those agents, it sets `workflows.inline_agents` to `{ type: "disabled" }`; the default, enabled, lets a workflow define agents of its own. With the setting off, a list with no agents yields a 400.

Direct delegation has a parallel control. `subagents.inline_agents`, enabled by default, allows the agent to delegate to agents it defines itself, and disabling it requires at least one roster agent in `subagents.predefined_agents` to avoid a 400.

Should the team add an advisor, a model consulted mid-turn, it goes in the same block as `advisor: { type: "enabled", model: ... }` and never as a roster entry. None of this applies on Amazon Bedrock, which takes only the `coordinator` type.